After an agent in Claude Managed Agents (beta) declares an MCP server named `github` through `addMcpServer`, a further step gives it that server's tools. The agent gets a tool entry, called an MCP toolset, that repeats the same server name. With the Anthropic Java SDK, the entry is a `BetaManagedAgentsMcpToolsetParams` with `mcpServerName` set, passed to `.addTool(...)` on the agent builder.

```java
import com.anthropic.models.beta.agents.BetaManagedAgentsMcpToolsetParams;

// On AgentCreateParams.builder(); "github" is the declared server's name
.addTool(BetaManagedAgentsMcpToolsetParams.builder()
    .mcpServerName("github")
    .build())
```